A file check in Inference hooks for Claude Enterprise asks the organization's AI security server for a verdict on an uploaded file; the capability is in beta and covers only some uploads on claude.ai. After the verdict, the check retains no copy of the file or of its file frame, the data sent to the server about that file. The check's own records contain no file name, label or content.